**`CLAUDE_CODE_AUTOMOUNT_ROOTS` in Claude Code on Linux**

`CLAUDE_CODE_AUTOMOUNT_ROOTS` is the variable to set on Linux when an autofs map root lies deeper than one folder below `/`. It accompanied a start-up improvement in Claude Code 2.1.323, released November 12, 2026: when `/home` is an autofs map, Claude Code no longer looks up files in `/home` itself.